**I set up hooks and permission rules for the Claude Code CLI a while ago. I assume I need to recreate all of them separately for the VS Code extension?**

No, there is nothing to duplicate. Permission rules, hooks, and environment variables are Claude Code settings, and the Claude Code VS Code extension shares them with the Claude Code CLI.

You have three ways to set them. For yourself, put them in `~/.claude/settings.json`. For a group working together, share them with your team. For a whole organization, use managed settings. These shared Claude Code settings are a separate thing from the extension's own options, such as `claudeCode.newLook`, which you change in VS Code's Settings editor.